# Code review: `financial_analyzer`, a custom skill for Claude

A teammate has asked to deploy this custom skill (a folder of instructions and scripts uploaded through the Claude API) to production. The review applies the Claude Cookbook's practices.

```
financial_analyzer/
├── SKILL.md
└── scripts/
    └── ratios.py
```

```python
# scripts/ratios.py
API_KEY = "pasted-key-goes-here"

def current_ratio(data):
    return data["current_assets"] / data["current_liabilities"]
```

**Blocking: the key on line 2.** Credentials such as API keys must never be hardcoded in a skill. Remove the line. Check `SKILL.md` as well, because no skill file should include sensitive data.

**Blocking: unchecked input.** `current_ratio` uses whatever `data` contains. Scripts in a skill should sanitize their inputs, so confirm that both values are present and numeric before dividing.

**Blocking: edge cases.** A company with zero current liabilities crashes this function. Scripts should handle such cases gracefully.

**Blocking: nothing has been tested.** A skill is always tested before production deployment. The recommended layout puts unit tests for scripts in `tests/`, beside `SKILL.md` and `scripts/`. Add that folder and cover the zero and missing-value cases.

**Requested: version control.** This folder arrived as a copy with no history. Track changes to the skill with Git.

**Requested: audit trail.** No record of skill usage exists yet. The Cookbook's security list calls for logging it.

**Fine as is.** A modular Python file in `scripts/` matches the recommended structure, which also accepts JS files there. The other optional pieces, `REFERENCE.md` for additional documentation and `assets/` for logos and templates, are not needed in this skill.